**My finance lead thinks we pay for every thinking block we send, even ones the API throws out under `drop_block`. We're on Claude Mythos 5.1. Is she right?**

She isn't. With `drop_block`, the opt-in behavior where the Claude API discards a replayed `thinking` block that no longer matches its conversation instead of returning a 400, the dropped blocks are not billed. Her instinct that dropping can cost money still has a basis, though the cost shows up elsewhere. Claude Mythos 5.1 can't read the dropped reasoning anymore, so it re-creates that reasoning, and doing so can increase output tokens. When you look for the financial effect of `drop_block`, look at output tokens in the conversations where blocks were dropped.